**Q: Agent Battle bot is up. Quickest way to poke it from a shell?**

Use two `curl` calls against the bot's HTTP API on port 8088. The first reads the bot's current state and pretty-prints the JSON with `jq`:

```bash
curl -s localhost:8088/state | jq .
```

The second sends an action, here a chat message:

```bash
curl -s -XPOST localhost:8088/action \
  -H 'content-type: application/json' \
  -d '{"name":"chat","args":{"text":"hello world"}}'
```

The POST body names the action (`chat`) and passes its arguments in `args`, and the request sets a JSON content-type header. These are steps four and five of the setup for the Agent Battle Minecraft bot server in anthropics/cwc-workshops, run after the Minecraft server and `bot.js` have been started.